Under SEP-2567 (created 2026-03-11), Model Context Protocol (MCP) proxies and gateways that route by `Mcp-Session-Id` lose their routing key. They needed that key only because their upstream servers were stateful. If the upstream is stateless, or if it migrates to explicit handles (server-minted IDs passed as tool parameters), the gateway needs no sticky routing at all. With handles, the state key travels in the tool arguments and any replica can serve it from shared storage.